**Is unrestricted outbound access a problem for a sandboxed agent?**

*The container is isolated, so leaving the network wide open can't hurt anything, right?*

It can. Isolation of the container does not close the network path. In a Claude Managed Agents (beta) environment, an open network lets data out: a single `bash` command can post a file to an outside host.

The controls for this risk are limited networking on the environment and the `web_fetch` domain list. `bash` runs in the sandbox and is limited by environment networking, while `web_fetch` runs on Anthropic's servers and has its own domain list. Even with both configured, the risk is lowered and not removed, so keep data that must never leave the sandbox out of it.